A note-taking system, a coding pattern or a research method is a personal preference. Excel formulas, PDF manipulation and data analysis count as domain expertise. Brand guidelines, compliance procedures and document templates belong to organizational workflows. In all three groups the aim is for Claude to carry out specialized work consistently and efficiently. For that aim, Anthropic's "Skills explained" guide of March 5, 2026 recommends Skills: folders of instructions, scripts and resources loaded when a task calls for them.